# Worked example: changing a shared type with Claude Code

Priya works on the API package of a monorepo and normally launches Claude Code from `packages/api/`. From there, Claude can read and write the files in that directory. Today she must update a type in `packages/shared/` that both `api` and `web` import. Because the change crosses packages, she has to grant access to the sibling directory.

She expects to do this once, so she prefers not to edit a settings file. The `--add-dir` flag grants access at runtime:

```bash
claude --add-dir ../shared
```

Claude can now read and edit the shared package. That result would be the same had she used the `/add-dir` command or listed the directory in the `additionalDirectories` setting, since every method grants reading and editing. The methods differ in whether the directory's CLAUDE.md, `.claude/rules/` files and skills load.

With the flag, the skills in the shared package are loaded. Its CLAUDE.md, which holds the package's conventions, is not, because a directory added with `--add-dir` or `/add-dir` supplies CLAUDE.md and rules files only when an environment variable is set. Priya wants Claude to see those conventions, so she starts the session again:

```bash
CLAUDE_CODE_ADDITIONAL_DIRECTORIES_CLAUDE_MD=1 claude --add-dir ../shared
```

This session has file access to `packages/shared/`, along with its skills, CLAUDE.md and rules files. When the work reaches the code in `packages/web/` that imports the type, Priya adds that package too with the `/add-dir` command.